Each month, an internal communications specialist at a logistics firm sorts product updates and forwards them to the right teams. A colleague mentioned an announcement about Claude Code continuing to work until a target is reached, and the specialist needs its exact title and a sense of where to route it.

The announcement is an entry in Anthropic's Claude changelog titled "Set a goal and Claude Code keeps working until it is met". It introduced the new `/goal` command, which takes a completion condition and keeps Claude looping across turns until that condition is true. The entry listed its surface as CLI and its department as Engineering.

With those two labels, the specialist can file the update under command-line tools and send it to the engineering group, quoting the title as written.